A bookkeeper has written a set of reusable instructions that teach Claude her month-end routine. She can't tell whether they work well, and she wants help testing and improving them. A packaged set of instructions like this is a skill, and the `skill-creator` skill is built for working on one. It ships in the skill-creator plugin in the GitHub repository anthropics/claude-plugins-official, at `plugins/skill-creator/skills/skill-creator/SKILL.md`.

Its description says it creates new skills, modifies and improves existing ones, and measures skill performance. It is meant for users who want to create a skill from scratch, edit or optimize an existing skill, run evals (tests of a skill), benchmark performance with variance analysis, or optimize a skill's description for better triggering accuracy. The bookkeeper's request covers two of these uses: running evals and optimizing a skill she already has.